The header value `managed-agents-2026-04-01` marks requests to Claude Managed Agents, which is in beta and requires it. SDK users do not add it by hand for four groups of calls, because the SDK sets it automatically on all of them:

```text
client.beta.agents.*
client.beta.environments.*
client.beta.sessions.*
client.beta.vaults.*
```

These groups cover agents, environments, sessions, and vaults on Anthropic's hosted surface for server-managed stateful agents.